**Q: We use Sentry but haven't paid for Seer. That rules out the sentry-autofix quickstart for us, doesn't it?**

No, it still runs. The sentry-autofix quickstart, a Claude Managed Agents project in anthropics/claude-quickstarts, requires a Sentry organization, but Seer is not mandatory. Seer is a paid Sentry add-on that supplies a root cause analysis of an issue, and the agent reads that analysis alongside the stack trace when it is available. Without Seer, the agent works from the stack trace alone and says so in the pull request it opens, so whoever reviews the fix can see that no Seer analysis was involved.